**Q: What does `/claude-api hillclimb` need before its "Cut latency" goal does anything useful?**

A runnable eval. An eval is your project's own quality test, and hillclimb with the goal "Cut latency" works by trying different prompt wordings against it. With nothing to run the wordings against, it has no basis for the search.

If your Claude API project lacks one, that gap is dealt with first. `/claude-api latency-optimize` states the absence once and offers `/claude-api build-eval`, which can run in the same session if you accept. You can still get a profile, a list of options and proposed diffs without an eval, but none of them is called a win, and timings are labeled "quality not checked".